**Which connectors a 3P deployment can use**

Leo, an IT lead at an architecture firm, has a wish list from staff: one homegrown drawing index and several connectors spotted in the Claude connector directory at claude.com/connectors. He needs to know which ones Claude Desktop on 3P can run.

As managed MCP servers, which are connectors deployed by an administrator, Leo can deploy any MCP server that users' devices can reach over HTTPS. Public and internal servers both qualify, so the drawing index works if laptops can reach it that way. Directory connectors qualify too, provided they aren't labeled "Made by Anthropic".

Connectors carrying that label are hosted on Anthropic infrastructure and are available only in standard Claude Desktop. Microsoft 365 is the one exception. Leo strikes the other "Made by Anthropic" items from his list.